**Q:** I need usage where the region is `emea` or `apac`, and the tier is `gold`. Can one Usage and Cost Analytics API request express that, and is there a cap?

**A:** Yes, one request does it. With project tag filters (beta header `analytics-usage-cost-2026-08-24`), values under one key are joined with OR, and separate keys are joined with AND:

```
tags[claude_project][region][]=emea
tags[claude_project][region][]=apac
tags[claude_project][tier][]=gold
```

Together these mean (`emea` OR `apac`) AND `gold`. The cap is 20 tag values for the whole request, counted in total rather than per key, so this example uses 3. A request with more than 20 returns a `400` error. These keys and values sit in the URL, where they can show up in request logs.